**Q: I'm a developer, not an admin. Claude Code gave me an email mismatch error at login, and IT says they've fixed our OneLogin setup. What do I do on my end?**

Run the login again from the Claude Code CLI:

```
claude auth login --enterprise
```

Then confirm that the email matches your provisioned seat, meaning the account your organization created for you. Do this after IT has corrected the OneLogin attribute mapping and completed a full provisioning sync. The error arises when OneLogin's SCIM provisioning and its SAML single sign-on send Claude different emails, a situation limited to Enterprise plans and Console organizations that use SCIM provisioning.